Self-Rendered is the custom UI approach for the Zoom Meeting SDK on Windows that pairs `IZoomSDKRenderer` with raw data: the app gets raw YUV420 frames for each participant and renders them itself. The Meeting SDK (Windows) skill of the Zoom plugin, in Anthropic's knowledge-work-plugins repository, names it as the right choice in three situations among others: when a developer needs to apply effects or filters to video, when they are building a custom rendering engine, and when they need full pixel control.